`/reload-plugins` is a command that you run inside a Claude Code session, and it applies your edits to a plugin under a local marketplace setup. That setup has two conditions: the marketplace was added from a local directory, and the plugin's entry uses a relative-path `source`. Claude Code then reads the plugin's files directly from that directory, for example `my-marketplace/plugins/`. Edits also take effect at the next session start, and neither route needs a change to the plugin's `version`.